AI Lawyer is a plugin listed on the Claude marketplace at claude.com/marketplace/plugins/ai-lawyer. Its listing names four areas of work: legal research, contract analysis, agreement drafting and workspace management. The first three concern legal content itself, while the fourth concerns the documents, conversations and cases a user keeps in AI Lawyer. The listing page carries an "Add to Claude" link for adding the plugin.